An engineering lead, Tomasz, worries that bringing an assistant into a busy Slack channel will tangle several investigations together. On a bad morning his team chases a failing build and a billing bug at once.

Claude Tag, which is Claude working inside Slack channels, separates longer tasks by thread. When someone tags `@Claude` at the channel's top level, the channel's own session picks the message up. If the task needs investigation, tools, or a longer exchange, it gets a working session, where Claude carries out that task, in a thread under the message. From then on, that thread is bound to its own session.

Tomasz's engineers can post the build problem and the billing problem as two top-level messages, each with `@Claude`. Both need investigation, so each gets its own thread and working session, and follow-up belongs in the matching thread.